**I assumed `reference_id` in an Inference hooks verdict was a ticket number shown to the blocked user. Can I put their email address in it so we can match things up?**

No on both counts. In Inference hooks, a Claude Enterprise feature, `reference_id` is your AI security server's own identifier for one evaluation, and the end user never sees it. Anthropic records it on the denial's `inference_hooks_request_denied` compliance activity.

Keep the value opaque, with no personal data and no request content. An email address also breaks the format: the field is a string or null of at most 50 characters drawn from `[A-Za-z0-9._:/-]`, which has no `@`. A generated ID works:

```json
{
  "action": "deny",
  "reference_id": "scan_01HXPT4R9V"
}
```

For text meant for the user, the verdict has a separate `deny_reason` field.